**Briefing for plant supervisors: what the morning pulse is for, and how it reports gaps**

*Subject.* The `morning-plant-pulse` skill, part of the Claude for Manufacturing plugin. The plugin is a reference implementation and is not actively maintained.

*Purpose.* The skill rebuilds the production report overnight and keeps one Operations Command Center dashboard per site. Its chain has two metrics, OEE visibility (OEE is overall equipment effectiveness) and supervisor hours, and the `daily-production-report` skill owns both. By the skill's own account, supervisor hours are earned through scheduled delivery, since the report is there before anyone builds it by hand.

*Notices a supervisor may see.* The skill instructs Claude to keep going when certain things are unavailable and to say what was lost. Three notices and their causes:

- **A list of tabs that could not be built.** The folder of scheduled exports was unavailable, so the run went connector-only. Every unbuilt tab is named, and the skill forbids treating a missing tab as empty.
- **A trend panel saying there is no history yet.** No stored day records, the records kept for each production day, were available. The week-over-week comparison is skipped in this case.
- **A dashboard URL with a note that the link was not saved.** The Open work page, which carries the `## Dashboards` line, could not be written. Claude is told to locate the dashboard by exact title, report its URL, and say plainly that the link was not saved.

*Reading the notices.* The first affects what the report covers, the second affects comparison over time, and the third affects only the saved link to the dashboard.